Capitec is one of South Africa's largest banks by client volume and the subject of a Claude customer case study. It serves over 26 million clients, and just over half of them do nearly all of their banking through the Capitec app rather than in a branch. Around 150 engineers keep that app running. They belong to a technology team of about 1,000 and rebuilt the app on Amazon Web Services (AWS) after years of strain.